`$asm.manifest` is the key that holds the manifest in an Allotrope Simple Model (ASM) JSON file, the part that links laboratory instrument data to ontologies and schemas. In the example given by the schema overview of the instrument-data-to-allotrope skill (Anthropic's bio-research plugin), it contains two lists, `vocabulary` and `contexts`, each holding a URL:

```json
"$asm.manifest": {
  "vocabulary": ["http://purl.allotrope.org/voc/afo/REC/2023/09/"],
  "contexts": ["http://purl.allotrope.org/json-ld/afo-context-REC-2023-09.jsonld"]
}
```